Under eager input streaming (`eager_input_streaming: true` on a tool), the Claude TypeScript SDK parses the tool's input when that tool's content block closes. Two failures are possible at that point in the beta tool runner. Input that parses but breaks the `betaZodTool` Zod schema is never handed to `run()`. JSON that cannot be parsed at all rejects the runner's iteration, so the loops must be wrapped in `try`/`catch`.

```typescript
try {
  for await (const messageStream of runner) {
    for await (const event of messageStream) {
      // handle events
    }
  }
} catch (err) {
  // unparseable tool input surfaces here
}
```